A cloud engineer at a shipping firm has a finished manifest for the Claude Office add-in and wants to roll it out before lunch, but the setup wizard keeps asking for proof that a model answers.

The `/claude-for-msft-365-install:setup` wizard, part of Anthropic's claude-for-msft-365-install plugin, tells Claude not to proceed to deployment until a model is confirmed reachable. A manifest that points at an unenabled model deploys fine and then fails silently at the first user message.

The required proof depends on how the add-in reaches Claude:

- **LLM gateway:** a 200 from a 1-token probe request.
- **Vertex AI:** the model confirmed as "Enabled" in Model Garden for the region.
- **Bedrock:** a test prompt that still answers 15 minutes after the first, because a first prompt can answer even if the AWS Marketplace subscription then fails.

Claude is also told to log the verified model name in the setup log, `~/Desktop/claude-for-msft-365-install-setup.md`.